A customer-managed encryption key (CMEK) restricts what an organization can do with Bundles in the Claude Tag API (beta, Claude Enterprise only). When an organization uses CMEK, a request that adds returns one of three errors: `403` `compliance_configuration_restricted`, `400` `cmek_operation_unsupported`, or `400` `cmek_not_ruled_out`. A request that only removes can return `403`. The restriction checks skip reads, yet any request from such an organization can get a `403` with no `error_code`.